Alerting at a warehouse-scheduling vendor fires only on failed API calls, and the team expects it to catch any client that loses Anthropic's sign-off. It won't. These clients are end customers who applied directly to Anthropic for zero data retention (ZDR) on Covered Models. Anthropic can withdraw an approval, and a request sent through the wrong Claude API workspace returns no error.

A scheduled job is the fix. It retrieves each client's user profile by ID, since the list call lacks the status, as in this Python call:

```python
client = anthropic.Anthropic()

profile = client.user_profiles.retrieve(profile_id)

print(profile.programs)
```

The job reads `programs.efs.features.data_retention_exemption.status`. For any client whose value is no longer `active`, the vendor moves requests out of the ZDR workspace and back to the workspace with 30-day retention.